**Surely `AsyncAnthropic` can run an ordinary synchronous middleware, as long as it only prints a line or two?**

No. In the Anthropic Python SDK, `AsyncAnthropic` accepts only async middleware, however little work the function does. Middleware is the hook that runs your code around each request and response, and the async client needs an async version of it.

Three things change in the conversion. The function is declared with `async def` instead of `def`. The call that forwards the request to the next handler is awaited:

```python
response = await call_next(request)
```

The annotations switch too: `AsyncCallNext` takes the place of `CallNext`, and `AsyncAPIResponse` takes the place of `APIResponse`. Code above the awaited call still runs on the way out, and code below it runs on the way back.